A grant-writing tool needs one finished response from Claude, and its Go developer prefers a non-streaming call. With a large `MaxTokens`, the call returns `streaming is required for operations that may take longer than 10 minutes`. She gave the context a 30-minute deadline, and the error stayed.

In the Anthropic Go SDK, a context timeout doesn't prevent this error. Any non-zero `option.WithRequestTimeout()` passed directly to the client or the request does, so pick a value long enough for the response. The default HTTP client still waits at most 10 minutes for response headers, so a longer wait also needs your own client through `option.WithHTTPClient()`.

```go
client := anthropic.NewClient(
	option.WithRequestTimeout(30*time.Minute),
	option.WithHTTPClient(&http.Client{}),
)
```

One risk remains: an idle connection can still drop. Streaming with `client.Messages.NewStreaming()` is the recommended way to avoid the error.